**Q: In Anthropic's single-agent-loop-kit, does each subagent that's called as a tool define its own output format?**

No. Step 4 of the kit's skill gives every subagent called as a tool the same response shape, defined in `templates/subagent_response.schema.json`. The object the main agent gets back holds four things:

- the conclusion
- the data the conclusion was based on
- the actions the subagent took
- its confidence or caveats

Events for the UI do not belong in this object. The skill sends them on a separate channel. So a device-diagnosis subagent and any other subagent wrapped as a tool report to the main agent in one common structure.